**Q: So I ran a load test with the MCP Inspector and loads of calls failed. Is there any way to see why from the summary, or do I only get a count?**

The summary tallies the reasons. `errorMessages` groups the thrown messages by frequency, keeping the first ten distinct ones and counting anything beyond those under `(other)`:

```json
"errorMessages": [{ "message": "Request timed out", "count": 23 }]
```

`toolErrorMessages` does the same job for results where the tool ran and returned `isError: true`. It takes the first text block of each such result and cuts it to 200 characters. If every call came back with `rate limited`, that text appears there, so you can tell server-side throttling from timeouts.